**Q: Should I create the new organization myself and link everything we own to be safe, before doing Enterprise Frontier Safeguards setup on Claude Platform?**

Plan it instead of linking by default. Three rules shape the list of organizations for Enterprise Frontier Safeguards (EFS), which is in beta:

- **Linking is required for use.** Until an organization is linked to your company in the Verification Portal, it can't use EFS.
- **Linking is hard to reverse.** Your company can't undo a link itself.
- **New organizations come with the terms.** If you pick a new organization during setup, the portal usually creates it as you accept the terms.

Write down which existing organizations need a link and whether you want a new one, and settle that before you click the setup button.